Writing the startup code for a school-timetabling agent's single-job container, a TypeScript developer begins parsing environment variables in order to hand each ID to the worker by hand.

The parsing can go. In self-hosted Claude Managed Agents, `EnvironmentWorker` services one claimed work item through `handleItem()` (`handle_item()` in Python, `HandleItem()` in Go), and needs no arguments when the container receives the right variables. It reads the IDs from `ANTHROPIC_SESSION_ID`, `ANTHROPIC_WORK_ID` and `ANTHROPIC_ENVIRONMENT_ID`, and the per-session secret from `ANTHROPIC_WORK_SECRET`. Here `controller` is aborted on SIGTERM or SIGINT:

```typescript
new EnvironmentWorker({ client, workdir: "/workspace", signal: controller.signal }).handleItem()
```

The secret can instead be passed explicitly as `workSecret` (TypeScript), `work_secret=` (Python) or `WorkSecret` (Go). Running on the secret alone needs TypeScript SDK 0.125.0, Python SDK 1.5.0 or Go SDK 1.72.0 or later. Keep `ANTHROPIC_ENVIRONMENT_KEY` out of the container, as it opens every session in the environment.